A chatbot builder already has a lookup engine and a summarizing engine for each document, and he picks between them with keyword checks such as "if 'summarize' in question". He would rather let an agent choose.

In the Claude Cookbook recipe "Multi-document agents" (published March 2, 2024; LlamaIndex, Python, Claude Opus 5.5), each query engine is wrapped as a `QueryEngineTool`. Its `ToolMetadata` gives it a name and a description of its purpose, with `wiki_title` naming the document:

```python
from llama_index.core.tools import QueryEngineTool, ToolMetadata

query_engine_tools = [
    QueryEngineTool(
        query_engine=vector_query_engine,
        metadata=ToolMetadata(
            name="vector_tool",
            description=(f"Useful for retrieving specific context from {wiki_title}"),
        ),
    ),
    QueryEngineTool(
        query_engine=summary_query_engine,
        metadata=ToolMetadata(
            name="summary_tool",
            description=(f"Useful for summarization questions related to {wiki_title}"),
        ),
    ),
]
```

The document's ReAct agent receives both and selects `vector_tool` or `summary_tool` based on the query.